Assistant, Vault and Workflows are among the key product surfaces of Harvey's legal AI platform where customers can select Claude models. According to Anthropic's case study on Harvey, customers choose Claude there to help review and draft documents faster and more efficiently. The drafting can follow the voice and tone of the customer's own organization or of its end customers.